Sales teams asking which accounts to contact today want those answers kept fresh. To refresh them regularly, one company swapped its homegrown scheduling infrastructure for scheduled deployments in Claude Managed Agents, and credits the change with a much simpler stack and better product cycles. That company is Actively AI, whose cross-account agentic search runs on Managed Agents.